A cell measured in only one of the two modalities, RNA or ATAC, is dropped before any preprocessing in the bio-research plugin's one-call MultiVI pipeline. The shared cells are found by intersecting cell names, and both AnnData objects are then subset to them with `.copy()`.

```python
common_cells = adata_rna.obs_names.intersection(adata_atac.obs_names)
adata_rna = adata_rna[common_cells].copy()
adata_atac = adata_atac[common_cells].copy()
```

These three lines are the opening data step of `analyze_multiome`, the complete-pipeline function in the scvi-tools skill's MultiVI reference (anthropics/knowledge-work-plugins).